The Tool access setting in Claude, which controls how connectors (connected services) load, is changed from inside a chat:

1. Open a chat with Claude.
2. Click the "+" button in the lower left corner of the chat, or type "/" to open the menu.
3. Mouse over "Connectors," then "Tool access."
4. Select the preferred mode: Auto, Always available, or On demand.

The selection applies only to that conversation and can be changed at any time.